# Design Note: A Log Record for Claude Messages API Calls

**Purpose.** Each successful (HTTP 200) call to `POST /v1/messages` on the Claude Messages API should produce one log row. This note maps response fields to columns, based on the shape of the sample response for `claude-opus-5-5`.

**Available fields.** The response is a JSON object of `"type": "message"` with `"role": "assistant"`. Alongside those two keys it has `id`, `model`, `content`, `container`, `usage`, `diagnostics`, `stop_reason`, `stop_sequence` and `stop_details`. The row is keyed on `id`.

**Two identifiers.** The message `id` starts with `msg_`. The nested `container` object has a separate `id` that starts with `container_`, so the two get different columns. The container's `expires_at` timestamp is stored next to it.

**Skills.** Because `container.skills` is an array, its entries go into a child table with the columns `skill_id`, `type` and `version`. A typical entry looks like this:

```json
{"skill_id": "pdf", "type": "anthropic", "version": "latest"}
```

**Token columns.** Seven paths under `usage` hold token counts, and three of them are nested:

- `usage.input_tokens`
- `usage.output_tokens`
- `usage.cache_creation_input_tokens`
- `usage.cache_read_input_tokens`
- `usage.cache_creation.ephemeral_1h_input_tokens`
- `usage.cache_creation.ephemeral_5m_input_tokens`
- `usage.output_tokens_details.thinking_tokens`

**Server tool columns.** The counts `web_fetch_requests` and `web_search_requests` live in `usage.server_tool_use`. They measure requests, so the schema keeps them apart from the token columns.

**Rejected check.** A proposed assertion that `output_tokens` never exceeds the request's `max_tokens` was dropped. The limit applies per call to the requested model, and a request that uses server tools can call the model more than once, which allows the reported output to be higher.